# Worked Example: Preparing a Message for the Zoom Mail REST API

Suppose a developer wants a server to send a meeting follow-up from a Zoom Mail mailbox. The Zoom Mail reference (`zmail-sdk.md`) in the zoom-apps-sdk skill of the partner-built Zoom plugin for Claude, found in the anthropics/knowledge-work-plugins repository, lists four limitations covering the account, the email format, the plugin context and the editor's HTML. The first two are the ones this server-side job runs into.

Before writing code, the developer checks the account. According to the reference, Zoom Mail integration calls for a Zoom Workplace Pro or higher (Pro+) account with Zoom Mail. Its prerequisites add that Pro accounts have Zoom Mail by default, while Business and Enterprise accounts must enable it.

Next comes the message. The reference says an email sent through the Zoom Mail REST API must follow RFC 2822 and be encoded in base64. Its helper builds the headers and body as one string and then encodes it:

```javascript
function generateEmailMessage(from, to, subject, body) {
  const message = `From: ${from}\nTo: ${to}\nSubject: ${subject}\n\n${body}`;
  return btoa(message);  // Base64 encode
}
```

The encoded string goes into the `raw` field of a JSON body posted to the send endpoint, with an OAuth bearer token:

```javascript
async function sendEmail(mailbox, toEmail, subject, body) {
  const encodedMessage = generateEmailMessage(mailbox, toEmail, subject, body);

  const response = await fetch(
    `https://api.zoom.us/v2/emails/mailboxes/${mailbox}/messages/send`,
    {
      method: 'POST',
      headers: {
        'Authorization': `Bearer ${accessToken}`,
        'Content-Type': 'application/json'
      },
      body: JSON.stringify({
        raw: encodedMessage
      })
    }
  );

  return response.json();
}
```

The reference's draft example encodes its message with the same helper and posts it to the mailbox's `/drafts` endpoint.